**Is there a library for generating temporary bearer tokens for Claude Platform on AWS? Which languages?**

AWS publishes token-generator libraries in three languages: JavaScript, Python and Java. Their GitHub repositories are:

- JavaScript: `aws/token-generator-for-aws-external-anthropic-js`
- Python: `aws/token-generator-for-aws-external-anthropic-python`
- Java: `aws/token-generator-for-aws-external-anthropic-java`

All three work alike. The library picks up your AWS credentials through the standard provider chain and returns a time-limited token, which Claude Platform on AWS calls a short-term API key. The caller sends that token in the request header `Authorization: Bearer <token>`. Installation steps and the full set of configuration options are in each repository's README.